**Q: I've built streaming agents before. With the Python Claude Agent SDK, I plan to join the `input_json_delta` chunks and treat that string as my structured result. Same data, right?**

Don't rely on it. The chunks that stream while `include_partial_messages` is on are unvalidated, so the joined string is unvalidated too. Take the validated JSON from `structured_output` on the final `ResultMessage`:

```python
from claude_agent_sdk import query, ResultMessage
from claude_agent_sdk.types import StreamEvent


async def run(prompt, options):
    # options: include_partial_messages=True, structured output configured
    async for message in query(prompt=prompt, options=options):
        if isinstance(message, StreamEvent):
            pass  # input_json_delta chunks here are unvalidated
        elif isinstance(message, ResultMessage):
            return message.structured_output  # validated
```

A `StreamEvent` wraps a raw Claude API streaming event, and the `ResultMessage` arrives when the agent has finished all its work.